**Who pays when the app has no API key?**

*Maybe a dumb question, but if my Swift app calls Claude with no key inside it and no server behind it, whose account gets charged?*

Yours. Claude for Foundation Models, the beta Swift package that plugs Claude into Apple's Foundation Models framework on OS 27, offers an authentication mode called `.appAttest`. Each installation verifies itself through Apple's App Attest service, and Anthropic then hands that device a short-lived access token. Usage under that token is billed to your workspace. You embed no API key, run no back end and operate no proxy.

Two conditions apply. The app's requests must go to the Claude API at `api.anthropic.com`, and the app must run on a physical device.

```swift
ClaudeLanguageModel(
  name: .sonnet5,
  auth: .appAttest(clientID: "clid_...")
)
```